After her design agency brought in new software, art director Lena noticed that projects felt different, though she could not say whether they had become cheaper. She had a clear list of what jobs used to cost and no term for what the tool had done to that list. The Production Lens in Claude Academy's AI Fluency for Creative Work course names it Technological Complexity: how technology acts on the production constraints of Time, Effort and Resources. Those three constraints are the baseline costs of making creative work, and Technological Complexity is the effect of a tool on them. Lena can go through each constraint in turn and ask what the software did to it. The course cautions that the answer is rarely a simple reduction, because technology tends to rearrange constraints.